**Q: Funny thing: my Claude Desktop tasks used to show an approval card whenever a built-in server was about to write something. In Auto mode I barely see those now. What happened, and can we keep the prompt for certain tools?**

Claude Desktop v19.39161.1 (2026-12-17) changed the behavior of `managedMcpServers`, the managed setting for MCP servers. In a task running in Auto mode, the safety check took over from the approval card for most write tools of built-in servers. That covers most of those tools, not all of them. To keep a prompt, an administrator can use `toolPolicy`: tools that `toolPolicy` sets to `ask` still ask, even in a task in Auto mode.